Wanting to prove that a pottery studio's class-reminder script no longer needs its API key, a developer blanks the key just before a test run:

```bash
export ANTHROPIC_API_KEY=""
```

The script should now sign in through Workload Identity Federation, exchanging an identity provider's JWT for an Anthropic token. Authentication fails with an empty credential instead.

The Anthropic SDK picks among credential sources by precedence, and an exported variable set to an empty string can still win its precedence slot. Writing `VAR=""` is therefore not a reliable way to disable a credential environment variable. Removing the variable is the fix:

```bash
unset ANTHROPIC_API_KEY
```

The same `unset VAR` form applies to any other credential variable the script should ignore, such as `ANTHROPIC_AUTH_TOKEN`.